**Okay, so I've told everyone to keep PHI away from Code and Cowork since we're on Microsoft Foundry. But typing a quick question on the Claude Desktop home screen is just ordinary chat, so that's fine, right?**

It isn't. In Claude Desktop on third-party (3P), Unified Claude, which combines chats and longer tasks into one experience, is on by default. It starts a task for each message sent from the home screen, and a task is a Cowork session. Cowork through Microsoft Foundry isn't a HIPAA Eligible Service, even with the HIPAA configuration enabled.

Extend your instruction to staff accordingly: when the app uses Microsoft Foundry, protected health information (PHI) stays out of home-screen messages as well as Code and Cowork sessions.